**Q: I applied to Anthropic's External Researcher Access Program a while ago and have heard nothing at all. Shouldn't I at least get a rejection letter telling me why?**

Anthropic doesn't send one. The External Researcher Access Program, which offers free API credits for AI safety and alignment research, receives a substantial number of applications, sometimes thousands in a single week. For that reason Anthropic cannot give individual responses to submissions it does not approve. It also reserves the right to reject a submission for any reason and does not explain its decision to each applicant. Anthropic does say that it carefully reviews all entries. Reviews take place on the first Monday of each month, so a recent application may still be waiting for its evaluation.